How wide should an exception be when a trusted MCP server has a non-RFC1918 address? For MCP tunnels on Claude Platform, a research preview feature, the answer is as narrow as possible: pick the smallest CIDR that still contains the server's address. The catch-all `0.0.0.0/0` would admit it too, but it removes server-side request forgery (SSRF) protection entirely and should be avoided outside local testing. The chosen CIDR goes in the tunnel proxy's `upstream.allowed_ips` setting, alongside the private ranges that other upstream servers use, because this setting overrides the default ranges.